**`helm upgrade` fails when moving self-hosted Claude Managed Agents to 0.20.0**

When `helm upgrade` fails during a Kubernetes upgrade of self-hosted Claude Managed Agents to 0.20.0, check the values files copied into the new archive's top directory. Those are the server's `cma-server-values.yaml` and every sandbox values file (`cma-values.yaml` is one example). Each of them, sandbox files included, has to declare the target version as a top-level key:

```yaml
release: 0.20.0
```